Slack's own IDs give you a way back to a channel whose saved identifier has stopped working, and your workspace list does the same for a workspace. Those lookups are needed because the Claude Tag API (beta, Claude Enterprise only) returns `404` for a stored ID after the channel or workspace is removed or reassigned a different ID. One caution applies: a simultaneous failure to list workspaces means the saved ID may be fine, so keep it while you resolve the listing error.